The DirectBooker plugin, according to its Claude marketplace listing, helps travelers discover, compare and book hotels at their destination. The listing says a traveler can look for accommodation in the right neighborhood, with the right vibe and with the amenities they need. It also states that DirectBooker shows photos, real-time rates and availability for every property.